**One data tool for several teams**

At an invoicing startup, the sales lead wants to find room to grow, the product manager wants to know why customers cancel, and the controller keeps fielding hard questions about the business. Operations manager Hana Okafor is asked whether one plugin could serve all three.

She checks who ChartMogul's MCP server, offered as a plugin in the Claude marketplace, is meant for. Its listing says it is built for founders and for go-to-market, product and finance teams, which covers her three colleagues and the founder as well. ChartMogul names the uses too: investigating business performance, identifying growth opportunities, uncovering churn drivers, exploring customer relationships and answering complex questions about a SaaS business. Hana matches growth opportunities to sales, churn drivers to product, and business performance to finance.